A folder of skills for a session's sandbox can take either of two forms in Claude Managed Agents on Amazon Bedrock. On the parameter side, the two forms are `BetaManagedAgentsSandboxPathSkillParams` and `BetaManagedAgentsS3MountSkillParams`, and the union that covers them is `BetaManagedAgentsSandboxSkillParams`. In API responses, the folder comes back as a `BetaManagedAgentsSandboxPathSkill` or a `BetaManagedAgentsS3MountSkill`, and that union is named `BetaManagedAgentsSandboxSkill`.